# Worked Example: One Local MCP Client, Two Authorization Servers

A developer builds a Model Context Protocol (MCP) client as a web application that runs on the user's machine and opens at `localhost`. It follows protocol version `2026-07-28` and holds no pre-registered credentials for either of the two authorization servers it meets.

**First server.** The client reads the OAuth Authorization Server metadata, since MCP clients SHOULD check it for Client ID Metadata Document support. It finds:

```json
{
  "client_id_metadata_document_supported": true
}
```

That property is how an authorization server announces that it accepts Client ID Metadata Documents, so the client presents its HTTPS metadata URL as its `client_id`.

**Second server.** Here the capability is unavailable. The client MAY fall back to pre-registration or to Dynamic Client Registration. The metadata lists a `registration_endpoint`, so the client picks Dynamic Client Registration, which is deprecated as of `2026-07-28` but kept for backwards compatibility.

This server also supports OpenID Connect (OIDC), so it may constrain redirect URIs according to `application_type`, as defined in OpenID Connect Dynamic Client Registration 1.0. Although the client runs in a browser, a locally-hosted web application accessed via `localhost` is a native application, like desktop applications, mobile apps and CLI tools. It SHOULD send `application_type: "native"`. Had it been a remote browser-based application served from a non-local host, `application_type: "web"` would be the value it SHOULD use.

Registration can still be refused. The client MUST be prepared for failures caused by redirect URI constraints on OIDC servers, and on rejection it SHOULD surface a meaningful error to the user or developer.